Over a screen share, a help desk technician asks Mateo, a mobile developer, to find out where his company's Claude Code rules are coming from. Mateo works in the Code tab of Claude Desktop, so he types `/status` there. A card opens, and the line the technician described is nowhere on it.

That card does not show the `Setting sources` line. To see which managed source (the origin of organization-deployed settings) Claude Code selected, Mateo needs the Claude Code CLI. He opens a terminal on his own machine, starts Claude Code there, runs `/status`, and reads `Setting sources`. If a `managed-settings.json` file supplies the policy, the line looks like this:

```text
Setting sources: Enterprise managed settings (file)
```